**`inference_data_privacy` in a bucket attach (Python SDK)**

`inference_data_privacy` carries the settings of an Admin API attach under Enterprise Frontier Safeguards (EFS, beta). It is sent in a workspace update, `POST /v1/organizations/workspaces/{workspace_id}`. `safeguards_storage` names your bucket's External Storage ID, and `human_review` is disabled because an attach alone leaves Anthropic Human Review on.

```python
client = anthropic.Anthropic()

workspace = client.beta.organization.workspaces.update(
    "wrkspc_01JwQvzr7rXLA5AGx3HKfFUJ",
    inference_data_privacy={
        "safeguards_storage": {
            "type": "external",
            "external_storage_id": "estrg_01SDCCSbTxrXDpWc1phhtcfK",
        },
        "human_review": {"type": "disabled"},
    },
    betas=["efs-2026-10-01"],
)
```

Treat the first successful attach as permanently tying the bucket to your key's or token's organization.